**Using the browser and computer toolsets in one request**

*Can browser use and computer use coexist in a Claude API request? Both have `screenshot`. How do I route?*

They can. For tasks that stay inside webpages, declare the browser use tool in the same request as the computer use tool (`computer_toolset_20260801`). The two toolsets work independently, and each has its own coordinate frame, so interpret a position according to the toolset that produced the call.

For routing, look at `toolset_name` on the `tool_use` block. Some member tools, the individual actions inside a toolset, share a name across the two, such as `screenshot` or `key`. A block carrying `"toolset_name": "computer"` is a computer action. Dispatch on the pair of `toolset_name` and `name`, since `name` alone can't tell the calls apart.